**Worked Example: From Plan to Execution in a Headless Claude Agent SDK Run**

A developer wants a Python Claude Agent SDK agent, running `claude-opus-5-5` without an interactive session, to work out a hiring strategy before it touches anything.

**Step 1: enable plan mode.** The developer sets `permission_mode="plan"`. The agent now analyzes the requirements, proposes solutions and lays out steps, while files stay unmodified and no commands are executed.

**Step 2: find the plan.** It can arrive in three ways: as direct text in the message stream, as content passed to the Write tool, or as a file in Claude's internal plan directory, which the Claude Cookbook's chief of staff agent reads at `~/.claude/plans`. The developer's code checks each one.

**Step 3: extract and validate.** For each candidate string `text`, the code looks for `<plan>` tags:

```python
import re

match = re.search(r"<plan>(.*?)</plan>", text, re.DOTALL)
extracted = match.group(1).strip() if match else ""
plan = extracted if len(extracted) > 200 else None
```

The 200-character threshold is the cookbook helper's default minimum length, and it exists to reject empty matches. A 40-character fragment between the tags yields `None`, whereas a 1,500-character plan passes. Content of exactly 200 characters is rejected, because it must be longer than the minimum.

**Step 4: move on to execution.** The cookbook notebook published September 12, 2025, which was configured with `claude-opus-5-5`, warned that plan mode had not been fully adapted for headless SDK use. The agent would attempt its `ExitPlanMode()` tool, relevant only in interactive mode. Following the notebook's remedy, the developer sends a follow-up query with `continue_conversation=True`, which lets the agent carry out its plan in context.